# Troubleshooting: Claude Code server-managed settings don't seem to reach a machine

**Symptom.** An Owner saved server-managed settings (Claude Code configuration that clients fetch from Anthropic's servers, available on Claude for Teams and Claude for Enterprise), yet one developer's Claude Code behaves as if no policy existed.

**Check whether the settings apply.** Have the developer run `/status` in a session and find the `Setting sources` line. When server-managed settings are in effect, that line lists `Enterprise managed settings` with `remote` in parentheses.

**Check the fetch itself.** On the affected machine, have the developer run:

```
claude doctor
```

This check needs Claude Code v2.1.248 or later. The `Managed settings (remote)` line gives one of four results:

* The delivered settings loaded.
* The organization has no server-managed settings configured.
* The fetch failed. The line names the cause and says whether a cached policy still applies.
* Claude Code skipped the fetch, and the line gives the reason.

If the fetch hasn't finished, the line reports that it is still in progress.

**Look at the shell environment.** A running session also shows the `Managed settings (remote)` line in `/status` after a failed fetch and for some causes of a skipped fetch. Two such causes are a third-party provider variable and a custom `ANTHROPIC_BASE_URL` exported in the user's shell.

**Consider a missing catch-all.** An Enterprise organization can deliver a separate configuration to each group of members (not yet available with HIPAA enabled). A member who matches no group configuration depends on the catch-all, and without one that member's local sessions receive no server-managed settings. Endpoint-managed settings, the kind deployed directly to the device, still apply. To fix this, open **Organization settings > Claude Code > Managed settings** on claude.ai, click **Set** on **Everyone else**, and add JSON for those members.